An MCP (Model Context Protocol) tool schema defines a tool's parameters; every MCP tool has one, and Claude Code displays it with `/mcp`. The plugin-dev tool-usage reference gives a JSON example with a `name`, a `description` and an `inputSchema` object. Inside `inputSchema`, `properties` gives each parameter a `type` and `description`, and the `required` array lists the mandatory ones.

```json
{
  "name": "asana_create_task",
  "description": "Create a new Asana task",
  "inputSchema": {
    "type": "object",
    "properties": {
      "name": {
        "type": "string",
        "description": "Task title"
      },
      "notes": {
        "type": "string",
        "description": "Task description"
      },
      "workspace": {
        "type": "string",
        "description": "Workspace GID"
      }
    },
    "required": ["name", "workspace"]
  }
}
```